**App data sent without conversation content or file names**

Conversation content, file contents, and even file names are absent from one category of data that the Claude Science desktop app reports to Anthropic. What it holds instead is information about the app, the device, and timing, with identifiers for the account and organization attached to telemetry events. It can be switched off, together with feedback, through a setting on the device. The category is usage telemetry and error reports.